**What happens if a manifest path points to nothing?**

*Renamed a folder in my Claude Code plugin, forgot to update `plugin.json`. How would I find out?*

There are two places to look. Every component path in the manifest must exist, and one that doesn't isn't loaded. Inside Claude Code, the **Errors** tab of `/plugin` lists it as `<component> path not found: <path>`, with the component and the missing path filled in.

From your shell, `claude plugin validate` reports the error `Path not found`. That command checks the paths under every component key, so one run after a rename covers `commands`, `skills`, `hooks` and the rest.